OPERATIONAL sources, in the discover-brand ranking of Tribe AI's Brand Voice plugin, are the brand applied in practice: they show how guidelines manifest in real content. Their trust weight is 0.8, one step below the 1.0 baseline given to official brand documentation. Signals for the category are templates that teams actively use, sales playbooks with messaging guidance, email sequences with an established tone, and presentation templates containing brand messaging. Listed examples include "Cold Email Templates Q4 2024" and "Enterprise Sales Playbook".